Anthropic's Marketing plugin can be personalized through a local settings file. Users configure three things there: their brand voice, their style guide and their target personas. With those in place, commands like `/draft-content` and `/brand-review` apply the brand standards automatically, without prompting for them each time.